Dana is building a video help desk for a parks authority that runs on Zoom's government version. She would rather change a dependency line than add addresses to her startup code.

The framework-integrations guide in the Zoom plugin for Claude (anthropics/knowledge-work-plugins) gives two ways to use the Zoom Video SDK with Zoom For Government (ZFG). The first suits her: install the ZFG-specific package version, `1.11.0-zfg`.

```json
{
  "dependencies": {
    "@zoom/videosdk": "1.11.0-zfg"
  }
}
```

With that version, the client is initialized with just two arguments:

```javascript
client.init('en-US', 'Global');
```

The second way is a custom web endpoint passed to `client.init`. According to the guide, ZFG also requires a separate SDK key from marketplace.zoomgov.com.